# Memo to a new teammate: our Claude Fable 5.1 tutor for an uncommon language

You're taking over the homework checker for the course taught in our little-known language, so here is what to know about refusals.

Claude Fable 5.1 runs safety classifiers, and a request they block comes back with `stop_reason: "refusal"`. Sometimes the blocked request was harmless, which is called a false positive. These are rarer than they were for Claude Fable 5 at its launch, but they haven't disappeared. Three situations raise the odds, and our checker can touch all three.

The first is the language itself. Lesser-known programming languages make false positives more likely, so give the model context on what the language is and how it works. Access to the language's documentation is one way to do that.

The second is the wording of the check. Students tend to care about compilation, and the tempting question is this one:

```text
Does this program compile without errors?
```

Compile-check phrasing is a known trigger. Send this question in its place:

```text
Are there any bugs in this program?
```

The third is tool output. A tool that returns base64-encoded data into the model's context can set off a false positive, and the recommended fix is removing that tool. Check what any new tool returns before you add it to the checker.

You don't need to drop the secure-coding unit. Asking Claude Fable 5.1 to find vulnerabilities in source code is allowed. If one of those exercises is refused, look for the three triggers above before concluding anything about the exercise.